**A GitOps team writes its first change procedure**

A bicycle-parts manufacturer manages its cluster through Argo CD, and a new hire reaches for `helm upgrade` to adjust the company's Claude Enterprise MCP tunnel. Argo CD installs have their own three steps for deploying a change:

1. Edit the values in the Argo CD Application.
2. Start a manual sync.
3. Watch the rollout with `kubectl`:

```bash
kubectl -n mcp-tunnel rollout status deployment/mcp-tunnel
kubectl -n mcp-tunnel get pods -l app.kubernetes.io/component=gateway
```

The rollout is finished when no old pod is left and each new pod is Ready, meaning connected to Anthropic. The Helm instructions still matter to this team: wherever Argo CD has no instructions of its own, the Helm ones apply, and the same fallback holds for `kubectl apply` installs, including Kustomize. The commands assume the default install name, `mcp-tunnel`.